**Which Zoom variables each API requires**

Telling apart the settings that every Zoom Team Chat project needs from those only a bot needs is the job of a template in the project root. Both the Team Chat API and the Chatbot API require `ZOOM_CLIENT_ID`, `ZOOM_CLIENT_SECRET` and `ZOOM_REDIRECT_URI`. Only the Chatbot API requires `ZOOM_BOT_JID`, `ZOOM_VERIFICATION_TOKEN` and `ZOOM_ACCOUNT_ID`, and `PORT=4000` is server configuration. The Zoom plugin's team-chat setup guide names that template `.env.example`:

```bash
# Zoom App Credentials (Required for both APIs)
ZOOM_CLIENT_ID=
ZOOM_CLIENT_SECRET=
ZOOM_REDIRECT_URI=http://YOUR_DEV_HOST:4000/auth/callback

# Chatbot Credentials (Required for Chatbot API only)
ZOOM_BOT_JID=
ZOOM_VERIFICATION_TOKEN=
ZOOM_ACCOUNT_ID=

# Server Configuration
PORT=4000
```